Monday morning, a solo advisor wants an overview of his book: which accounts he has, what they hold, and whether any alerts or client inquiries are waiting. Opening accounts one after another is what he hopes to avoid.

He custodies with Schwab Advisor Services, whose connector gives Claude read-only access to Schwab Advisor Center information. The list tools of the Schwab Advisor Services connector include these ten:

```
schwab-as-list-accounts
schwab-as-list-master-accounts
schwab-as-list-account-owners
schwab-as-list-profiles
schwab-as-list-balances
schwab-as-list-positions
schwab-as-list-rgl-transactions
schwab-as-list-alerts
schwab-as-list-alert-details
schwab-as-list-client-inquiries
```

By their names, the first four concern accounts, master accounts, owners and profiles. The next three concern balances, positions and `rgl` transactions, and the last three concern alerts, alert details and client inquiries. He puts his questions to Claude in plain language and remains solely responsible for verifying the responses.